Wanting to cut off a former vendor's reporting tool for good, Sofia plans to switch off the **Analytics API** setting in Claude for Government for a few weeks and turn it back on later for an in-house project. She expects the vendor's credential to be gone by then.

It would still exist. Turning off the **Compliance API**, **Analytics API**, or **Tenant usage keys** setting revokes nothing, and any key left unrevoked starts working again as soon as the setting returns.

The vendor's credential is an admin API key, a read-only key for scripts, and ending it permanently takes a revocation. Sofia, an Owner, opens **Settings > Admin API keys** in the organization admin portal, finds the key by the last characters in its **Key** column, clicks **Revoke**, and confirms in the dialog. That takes effect immediately and can't be undone.